**Q: I got `"1616173619.000000000 1500"` for a timestamp from Snowflake's SQL API, and `"18262"` for a date. How on earth do I read these?**

The snowflake-api skill's reference in Anthropic's claude-tag-plugins repository gives the encodings. A `date` is a whole number of days since the epoch, written as a string, which explains `"18262"`. Values of type `timestamp_ltz` and `timestamp_ntz` are seconds since the epoch with 9 decimal places, and `time` uses the same format counted from midnight, as in `"82919.000000000"`.

Your first value is a `timestamp_tz`: epoch seconds, a space, then an encoded timezone offset. Subtract 1440 from that last number to get the offset in minutes. Here 1500 minus 1440 is 60, so the offset is `+0100`.